**Switching one session to the quicker option is rejected**

A language-practice app lets tutors flip a live conversation to quicker replies by swapping the session's model. Its models are served through Microsoft Foundry. Since the upgrade of self-hosted Claude Managed Agents from 0.16.0, the swap no longer works, and edits to the fast agents won't save.

The feature involved is fast mode, which has requirements to meet after an upgrade from 0.16.0 or earlier. The affected agents use fast mode with Claude Opus 4.8, or with any model on Amazon Bedrock, Microsoft Foundry, or a `bedrock-invoke` model gateway.

Until such agents meet the fast mode requirements, they can't be saved, and a session's model can't be overridden with fast mode. Existing ones keep running at standard speed with no error. Updating the agents to meet the requirements is the fix.